**Claude can't find `npm` or `node` in Claude Desktop**

A session in the **Code** tab of Claude Desktop may fail to locate tools you have installed, for example `node`, `npm`, or other command-line programs. Start by running the same tools in your normal terminal to see that they work there. A restart of the desktop app makes it load environment variables afresh, and the variable to inspect in your shell profile is PATH, which must be set up correctly.